**Q: Recurring reminder in a tool loop: move one message forward each round, or add a new one?**

Add a new one. Per-turn reminders in a tool loop are the main use of turn-scoped system messages in the Claude Messages API (`role: "system"` with `clear_at: "next_user_message"`, in beta behind the `mid-conversation-system-clear-at-2026-08-21` header). Whenever the model should see the reminder, append it after the `tool_result` message and leave every earlier copy untouched. Only copies positioned after the last user message reach the model, so repetition in your array doesn't become repetition in what the model reads.

One model needs a lighter touch: Claude Sonnet 5.5 might ignore a reminder that follows every tool result, so send reminders less often on that model.